# Bug ticket: `rename` skips path validation in our Python memory handler

**Component.** The Python code that executes Claude's memory tool commands. The tool is client-side: Claude asks for file operations under `/memories`, and our application carries them out.

**Observed.** In this illustrative ticket, `view` and `create` validate `path`, while `rename` sends `old_path` and `new_path` to the filesystem unchecked.

**Impact.** A value like `/memories/../../secrets.env` climbs out of the memory directory, which is a directory traversal attack. Guarding a few commands leaves the others open, so every path in every command must be validated, including both of the paths that `rename` receives.

**Fix.** Resolve each path to its canonical form with Python's built-in `pathlib` utilities, then confirm that the result still sits inside the memory directory:

```python
from pathlib import Path

ROOT = Path("/srv/agent-memory").resolve()

def safe_path(requested: str) -> Path:
    if not requested.startswith("/memories"):
        raise ValueError(requested)
    relative = requested.removeprefix("/memories").lstrip("/")
    target = (ROOT / relative).resolve()
    target.relative_to(ROOT)  # ValueError when outside ROOT
    return target

def checked_rename_paths(old_path: str, new_path: str):
    return safe_path(old_path), safe_path(new_path)
```

**Reporting failures.** Memory tool error handling resembles that of the text editor tool, and each command comes with its own error messages. For `rename`, a missing source yields `Error: The path {old_path} does not exist`, and an occupied destination yields `Error: The destination {new_path} already exists`, without overwriting. Claude learns about a failure from the tool result, where the message goes in `content` and `is_error` is `true`:

```json
{
  "type": "tool_result",
  "tool_use_id": "toolu_01C4D5E6F7G8H9I0J1K2L3M4",
  "content": "Error: The destination /memories/final.txt already exists",
  "is_error": true
}
```

**Done when.** All six commands (`view`, `create`, `str_replace`, `insert`, `delete` and `rename`) pass their paths through `safe_path`.